**I'm new to industrial tech. Why can't a factory or utility just hand its engineers an ordinary chatbot? What does Anthropic's story on IFS Nexus Black say about that?**

Anthropic's customer story on IFS Nexus Black argues that industrial companies need AI that works in their actual operating environments, and it gives three examples. An engineer who is wearing gloves can't type into a chatbot. An offshore wind farm needs systems that function without signal. A manufacturing plant needs solutions that "speak the language" of its 40-year-old machinery.

Errors are also expensive in these settings. One mistake, the story says, prolongs a power outage, shuts down a production line or costs millions in wasted inventory, and results need to happen fast.